**Questions and answers: automatic escalation and automatic fixes at Delight.ai**

Clara Park is a software engineer on Sendbird's AI/ML team, where she builds internal tooling for Delight.ai's customer support AI agents. Two ideas from her interview with Anthropic involve a system deciding or acting without a person prompting it.

*Which recent Claude Platform capability did Park single out?*
She named the advisor tool in Claude and said it was exactly what her team had been trying to build itself.

*How does she say the advisor tool works?*
The work runs start to finish on a faster, cheaper model. On hitting a problem beyond what it can figure out alone, that model pauses and consults Opus, takes back a plan or a correction, and carries on. In her words, "Opus only steps in at the hard moments, not for every response."

*Why did her team want this?*
Park argued that lighter tasks have no need for Opus on every turn, while truly complex queries require its reasoning. The team was after something that could recognize which kind of case it faced automatically.

*What is Zero-Touch Improvement?*
It is Delight.ai's name for a planned capability that Park called "AI improving AI." The agent would keep learning continuously, customers would be able to see what was going wrong and why, and fixes would take place without a human in the loop.

*How did fixes work when Park gave the interview?*
Customers had to go to Delight.ai to get an issue diagnosed and a fix deployed. The team's aim was for customers to own that process.